**A Conversation About References in a Pairwise Claude Eval**

Two engineers are hillclimbing a Claude app that generates landing pages, which means they revise its prompt round by round and keep improvements. Their eval is pairwise: a judge compares each variant's page with a reference page from the baseline and picks the better one.

**Priya:** The reference pages are a few rounds old. Should I rerun the baseline so they're fresh?

**Tomas:** Leave them. We wrote the baseline's outputs to disk once, as `baseline/ref/<id>.html`, and every variant's new output is judged against those frozen files. A regenerated reference would shift the meaning of the win rate between rounds, and nothing would warn us.

**Priya:** The baseline's own rows have nothing to be compared with, though. Can I leave the metric blank there?

**Tomas:** A blank would break the report, since the primary metric can't be missing on the reference variant. Those rows carry the neutral value:

```python
baseline_row = {"id": "case_012", "win": 0.5}
```

**Priya:** Here's my real worry. Variant four wins close to 100% of cases, and variant five does too. I can't tell them apart.

**Tomas:** Then the metric has saturated and stopped discriminating. We freeze variant four's outputs as a second reference and judge later variants against it as well.

**Priya:** And we retire the original?

**Tomas:** We keep it. The second reference is added without replacing the first, and both win-rate columns carry forward into later rounds.